Business impact comes before product when the recipient is an executive, and the writing should be formal, concise and focused on outcomes. A contact who has gone dark is handled differently, with a brief, casual, low-pressure note that admits the gap and asks for something easy. These two approaches are set out in the "Tone Calibration by Context" table of the formats guide for the compose-outreach skill, part of the Common Room plugin in Anthropic's knowledge-work-plugins GitHub repository.